A note in a call center's internal wiki, dated December 2024, reads: "Shared scoring rubric rarely gets reused from cache in overnight jobs, not worth it." The team still scores thousands of call transcripts each night through Claude's Message Batches API, which processes messages asynchronously, and every request repeats that rubric.

The note predates a relevant change. On January 10, 2025, Anthropic optimized support for prompt caching in the Message Batches API to improve the cache hit rate. Prompt caching reuses prompt content across requests, and the hit rate is how often a request finds its content already cached.

A measurement taken before January 10, 2025 describes the earlier behavior. The sensible step is to mark the rubric for caching in the batch requests again, run a night's transcripts, and measure afresh.